**Question: Under `auto`, whose words does the server weigh when a subagent wants to run a tool?**

Yours, as sent on the primary thread. In a multiagent session of Claude Managed Agents (beta, `managed-agents-2026-04-01`), a coordinator agent delegates to subagents, and each one runs in its own thread. The `auto` tool permission lets the server allow or deny a call, and a call with no determination pauses for your approval. Two inputs count as your intent: the text of your `user.message` events and the description in a `user.define_outcome` event, both on the primary thread.

That rule defines intent. It does not limit what the server sees. The server can still read other text in the session, and that text can sway an `auto` decision, including toward allowing a call.